Where should the definition of a Claude API agent or environment live? The recommended answer is the project's own repository, as files: an `agents/` directory, an `environments/` directory and `claude-lock.json`. A terminal is the place to inspect the resources. Syncing the files can be a manual step or a CI step, and in both cases the Anthropic CLI command for it is `ant apply`.